Up to 24 hours, counted from the most recent use, is how long a JSON schema sent to Claude can remain cached. That cache holds only the schema: the prompt and the text that Claude generates are not stored. The same handling applies whether the schema shapes JSON output or belongs to a tool with `strict: true`, because both share one grammar pipeline. These are the zero data retention (ZDR) terms for structured outputs, whose eligibility is listed as qualified. Covered Models are subject to restrictions.